**Which clients won't work with a vaulted environment variable?**

*Before migrating a pile of tools into Claude Managed Agents sandboxes, I'd like a rule for predicting which ones break when their key comes from a vault.*

Ask whether the client needs the real value locally. The secret is substituted at egress, after the request leaves the sandbox, so code inside only has an opaque placeholder. Two kinds of client are affected:

- **Format checkers.** A CLI that verifies the key's shape, such as that it starts with `sk-`, sees the placeholder and may fail at startup before any network call.
- **Request signers.** A client that computes a signature from the secret, AWS SigV4 for example, signs with the placeholder, and the service rejects the request.

One alternative is a custom tool, where your own application holds the credential, makes the call and returns the result.